Omnicasa is a plugin listed in the Claude marketplace that brings a user's Omnicasa real estate data into Claude. The plugin takes its name from Omnicasa, a real estate CRM, and it covers five kinds of data: agenda, properties, contacts, tasks and messages. To use it, a person signs in with their Omnicasa account. The marketplace listing offers an "Add to Claude" link.